One interruption never troubles a patent-landscape explorer, but searches that get interrupted two or three times end in a 400 error. The developer stores a single "pending reply" slot and replaces it each time Claude comes back unfinished.

Each unfinished reply is a `pause_turn` response, which the Claude API sends when the server-side loop for tools such as web search reaches its iteration limit. These responses depend on one another. A later one can open with the result of a tool call made in an earlier one, and the API returns a 400 if that call is missing from the conversation. Replacing the slot deletes exactly such calls.

Append every paused response as its own new assistant message, unchanged, and remove none of them. In Python:

```python
messages.append({"role": "assistant", "content": response.content})
```

After three pauses, `messages` holds all three paused responses, in order.